**Accepted values for `policyHelper.refreshIntervalMs`**

`policyHelper.refreshIntervalMs`, the Claude Code managed setting for background re-runs of the policy helper executable, takes an integer in milliseconds. The value `0` disables refresh. Every other value has to be `60000` or higher. The key is unset by default, and in that state Claude Code runs the helper once, at startup. This configuration uses the shortest interval allowed:

```json
{
  "policyHelper": {
    "path": "/usr/local/bin/claude-policy",
    "refreshIntervalMs": 60000
  }
}
```